The `console` section of the settings file on a self-hosted Claude Managed Agents server controls whether the server serves its browser console, which it does by default. Setting `serve` to `false` switches it off; create the section if the file lacks one:

```yaml
console:
  serve: false
```

Restart the servers afterward. The console is then no longer served, while agents and sessions go on working through the API.